# Finding out what a role permits

A department head at a university, Dr. Okafor, is asked to approve a role for a new research coordinator. Before agreeing, she asks a developer on her staff to find out which permissions come with it.

The developer turns to List Compliance Role Permissions in the Claude Compliance API. This endpoint lists the permissions of a given role in an organization, and it is called with GET:

```
GET /v1/compliance/organizations/{org_uuid}/roles/{role_id}/permissions
```

Here `org_uuid` stands for the organization's identifier and `role_id` for the identifier of the role in question. The path begins exactly like that of Get Compliance Role, `/v1/compliance/organizations/{org_uuid}/roles/{role_id}`, and then adds the segment `/permissions`. Without that last segment, the developer would be calling Get Compliance Role. With it, the request asks for the permissions of the role Dr. Okafor is reviewing.